Olivia organizes remote rehearsals for an amateur choir and is coding the call page herself. Singers need camera, sound, screen sharing for sheet music and a chat, and she wants to know where to switch those on.

With the Zoom Video SDK UI Toolkit, Zoom's pre-built video interface, they go in the session config. The React example in the Zoom plugin for Claude writes it like this:

```typescript
const config = {
  videoSDKJWT: signature,
  sessionName,
  userName,
  featuresOptions: {
    video: { enable: true },
    audio: { enable: true },
    share: { enable: true },
    chat: { enable: true },
    users: { enable: true },
    settings: { enable: true }
  }
};
```

`videoSDKJWT` takes the signature, the JWT that the app's backend returned. `sessionName` and `userName` name the session and the person joining. Inside `featuresOptions`, each feature has its own key and is turned on with `{ enable: true }`. Olivia passes this object to the toolkit when joining the rehearsal.